**Taking a Slack channel out of Claude Tag**

An organization that wants a Slack channel removed from Claude Tag sends a DELETE request to the Claude API for that channel. There is no undo, because none of the data the removal deletes can be restored. The request goes to `/v1/organizations/claude_tag/slack_channels/{id}`, with the channel's `slch_` identifier in place of `{id}`. This call is named Remove Slack Channel, and it belongs to the beta organization endpoints.